From $11M to over $20M: that was the climb in average deal size during 2026 that Anthropic reports in a customer case study about an investment bank using the Claude Agent SDK. The bank is OffDeal, an AI-native firm that pairs bankers with software engineers and advises founder-led businesses on selling their companies, with help from its Claude-powered agent, Archie.